**Q: We build on the Claude API for customers who have their own Anthropic organizations. Can a request be charged to the customer instead of us?**

In the beta Messages API, the optional `billing_policy` parameter declares which organization is billed. This value bills the customer behind the user profile named in the `anthropic-user-profile-id` header instead of your organization:

```json
{"type": "billing_policy", "bill_to": "user_profile"}
```

If that customer has not linked an Anthropic organization to the profile, or has not allowed your organization to bill it, the request is rejected rather than billed to you. Omitting the field, or sending `"bill_to": "self"` (the default), bills you as usual. Message Batches does not currently support `"bill_to": "user_profile"`, so this option is unavailable for requests in a batch.